Marcus, a backend developer, gave his Claude-based coding agent a way to write files and thought that was enough. Its edits keep clashing with what the files already hold, and he has taken to fixing them by hand afterward.

His agent skips "reading before writing." This is how environment inspection, the practice of letting Claude observe its surroundings, applies to file operations. Before Claude can modify code, it needs to understand what currently exists in the file, and it gets that understanding by reading the file first. The step may seem obvious, but it is critical, and many developers overlook it when building agents.

For Marcus, the fix is to reorder the work: Claude reads the target file's contents, then makes the change. He can guide Claude toward this inspection step with an instruction in the agent's system prompt.